The comparable companies table in Task 3 of the initiating-coverage skill, in Anthropic's financial-services repository, has a mandatory format. Its columns are company, ticker, market cap in $B, EV/Revenue LTM and NTM, EV/EBITDA LTM and NTM, P/E NTM, revenue growth and EBITDA margin. Each peer gets a row, and the target company has a separate row. A note below gives the date of the market data, defines LTM (Last Twelve Months) and NTM (Next Twelve Months), and lists the data sources.